Status line update triggers are the events that make Claude Code re-run the shell script behind its status line, the customizable bar at the bottom of the interface. They include a new assistant message arriving, `/compact` finishing, the permission mode changing, and Vim mode toggling. Changing the `command` in your `statusLine` settings is also a trigger. So is a `refreshInterval` timer elapsing, but only if you have set that optional field.